"Restrict to Ask" is an organization tool policy whose effect on connector tools changed in Claude Desktop v2.16120.0 (2026-09-29), for Cowork tasks running on the user's computer. A connector tool with this policy began asking for the user's approval, including in "Skip all approvals" mode. That applied to newly started tasks only. The release also changed ask policies on file tools: they show an approval prompt instead of refusing the call.